**No exchanges listed when connecting to Tres Finance**

The link https://help.tres.finance is the fallback for an empty list of validated exchanges. In that situation Claude lets the user know and points them to that address. The list in question is requested live from the TRES MCP through `allValidatedExchanges`:

```graphql
ledgerFilters {
  allValidatedExchanges {
    id
    displayName
  }
}
```

The skill that prescribes this recovery is tres-wallets-upload, which belongs to the TRES Finance plugin for Claude Code.